An illustrator has a shop section on Etsy with two dozen botanical prints, all described with the same recurring terms for paper and framing. He wants the entire section in German, and it would bother him if "art print" came out as one word on the fern page and a different word on the poppy page.

This batch job fits `translate-many-listings`, a skill in the Translate Listings for Etsy plugin on the Claude marketplace. It translates several Etsy listings into one language, with the same words used throughout, and it sends each listing after approval. The illustrator therefore approves a translated print before it goes to his shop. The skill is meant for cases such as a seller wanting to translate a section or a list of listings. The single target language sets it apart from the plugin's `translate-listing` skill, which takes a listing into one or more languages.